Single sign-on is absent by default from a self-hosted Claude Managed Agents server, so a pause request there identifies its caller with the server API key, placed in `x-api-key`. A caller with a single sign-on token replaces that header, in the pause request and in later requests, with the `Authorization` header:

```bash
-H "Authorization: Bearer $ANTHROPIC_AUTH_TOKEN"
```